A procurement specialist is scoring AI vendors and has a column for how quickly engineers get answers when they are stuck mid-project. He wants a customer's first-hand account of working with Anthropic.

Scribd, Inc. gave one in Anthropic's case study about its use of Claude to generate metadata for user-uploaded documents. Steve Neola, Senior Director of Product at Scribd, said: “The support interaction was really impressive.” He described the arrangement this way: “We had a Slack channel where we could ask questions in real time and get feedback, which enabled faster turnarounds and implementation efficiency.” For the scoring sheet, the mechanism was a Slack channel, and the benefits Neola cited were quicker turnarounds and more efficient implementation. His comments describe Scribd's own experience during that project.